A cloud engineer whose company uses Claude on Google Cloud (Anthropic managed) copied a key-testing command that points at `api.anthropic.com` and expects an Anthropic API key. She works with gcloud credentials and a Google Cloud project, so the command does not match her setup.

The Validate External Key endpoint, in the Claude API's beta organization API, has a form for Google Cloud (Anthropic managed). It goes to `claude.googleapis.com`, names the project in the path, and authenticates with a gcloud application-default access token in place of an Anthropic API key:

```bash
curl https://claude.googleapis.com/v1/projects/$ANTHROPIC_GOOGLE_CLOUD_PROJECT/locations/global/claudeOrganization/invoke/v1/organizations/external_keys/$EXTERNAL_KEY_ID/validate \
    -X POST \
    -H 'Content-Length: 0' \
    -H 'anthropic-version: 2026-10-21' \
    -H "Authorization: Bearer $(gcloud auth application-default print-access-token)"
```

She sets `ANTHROPIC_GOOGLE_CLOUD_PROJECT` to her project and `EXTERNAL_KEY_ID` to the External Key's ID. The call validates that key config against the customer's KMS (key management service) with an encrypt/decrypt roundtrip.